**We call the Claude API directly today and may add Claude Platform on AWS. Will self-hosted agent sandboxes be at the same maturity level on both?**

Yes. The Claude API and Claude Platform on AWS each offer self-hosted sandboxes through the Managed Agents API, each lists the status as beta, and each covers all models. A self-hosted sandbox is an environment where your own worker process runs the agent's tool calls while Anthropic runs the agent.

Availability matches, but worker authentication does not. On Claude Platform on AWS, the worker authenticates with AWS IAM (SigV4) or with an API key generated in the AWS Console, and environment keys generated in the Claude Console don't work there. Plan for that credential change when you add the second platform.